Wordsmith's Claude-powered platform processes 400-page contract bundles with 300-point compliance checks in 4-5 minutes, according to Anthropic's case study on the legal technology company. A single contract review bundle could hold 400 pages across multiple agreements. Before, paralegals took three to four days to analyze such a bundle against compliance playbooks, the lists of points that contracts are checked against, and business decisions waited in the meantime.